Two colleagues compare screens. When the API fails to answer, Lena's Claude Code hangs for ten minutes before failing, while Omar's aborts sooner, retries, and prints how long each try lasted.

Their versions differ, and `claude --version` shows which each one runs. Before v2.1.242, Claude Code waited out the full `API_TIMEOUT_MS` request timeout, 10 minutes by default, before failing an unanswered streaming request. That matches Lena's hang.

A second change came later. Before v2.1.261, the retry waited the same deadline as the first attempt, and the `No response from API` message showed no durations. From v2.1.261, the message reads like `waited 3m, then 10m on the retry`, and the retry has its own wait, one second less than `API_TIMEOUT_MS`. Amazon Bedrock is the exception: its retry still uses the first deadline and shows one duration.